Classifying a drug before choosing an FDA pathway means settling novelty (new chemical entity, or NCE, versus previously approved moiety), over-the-counter versus prescription status under 21 CFR 330-358, controlled-substance status under 21 CFR 1308 (Schedule I-V), and product type: small molecule, biologic or biosimilar. Claude answers these questions by searching Drugs@FDA and the Orange Book for the drug's name. This is the first task in Step 2.2 of the research step of the clinical-trial-protocol skill (anthropics/healthcare on GitHub), a workflow that applies solely to interventions typed "drug" or "biologics".